**Do I need a fresh agent and environment for each conversation in Claude Managed Agents?**

No. In Claude Managed Agents (beta, header `managed-agents-2026-04-01`), you create the agent and the environment one time and reuse both across sessions. The agent holds the model, system prompt and tools, and the environment carries settings such as networking. Each session points to them through `agent` and `environment_id`. In Python, with `agent` returned earlier by `client.beta.agents.create(...)`:

```python
# Once
environment = client.beta.environments.create(
    name="weather-env",
    config={
        "type": "cloud",
        "networking": {"type": "limited", "allow_package_managers": True},
    },
)

# For each session
session = client.beta.sessions.create(
    agent={"type": "agent", "id": agent.id, "version": agent.version},
    environment_id=environment.id,
)
```

This example environment is of type `cloud`, with `limited` networking and package managers allowed.